`Monitor(tail *)` is an example of a hook `if` condition in Claude Code that targets the Monitor tool. Version 2.1.314, released October 30, 2026, changed conditions of this kind to match the Monitor tool's shell commands. The matching followed the pattern already set by `Bash(tail *)`, which matches the Bash tool's commands.

```
Monitor(tail *)
Bash(tail *)
```